Before patching servers, the lone developer of a genealogy-research product wants a quick terminal readout of how many agent jobs are lined up. So far he has guessed from the time of day.

The Anthropic Python SDK reads this from a self-hosted Claude Managed Agents environment (beta, header `managed-agents-2026-04-01`) in a few lines. The environment's ID is the only argument:

```python
import os

import anthropic

client = anthropic.Anthropic()

stats = client.beta.environments.work.stats(os.environ["ANTHROPIC_ENVIRONMENT_ID"])
print(f"depth={stats.depth} pending={stats.pending}")
```

`depth` counts items waiting to be claimed, and `pending` counts items that a worker claimed but hasn't acknowledged. He should run the script away from the worker host with the organization API key, because setting `ANTHROPIC_API_KEY` on that host exposes an organization-scoped credential to agent tool calls.